**When the same wallet appears twice in one Tres upload**

Two rows get an error mark when a batch of wallets bound for Tres Finance contains a duplicate, because Claude flags both of them. Clearing the problem takes action on just one row, which the user must either remove or fix. The TRES Finance plugin for Claude Code sets out this behaviour in its tres-wallets-upload skill, among the error and recovery rules.